**Q: Self-hosted sandbox plus memory store in Claude Managed Agents. Who holds what?**

Your infrastructure holds the sandbox side: with a self-hosted sandbox, tool execution and the sandbox filesystem stay on infrastructure you control. Anthropic holds the memory store: the contents of any attached memory store remain stored by Anthropic and are copied to your sandbox for the session. Finding those contents in your sandbox during a session means you are looking at a copy, and self-hosting has not moved the store itself.

Model requests are a third piece. The geography that serves them comes from `inference_geo` in the agent's model configuration, a per-session override at session creation, or, for an agent without a pin, the workspace's default inference geo.